**`thinking-binding-controls-2026-08-01` beta (Claude API, Python SDK)**

The `thinking-binding-controls-2026-08-01` beta header lets a request to Claude Sonnet 5.5 choose what happens when a replayed thinking block no longer matches the conversation before it. Pass it in `betas` on `client.beta.messages.create`, and set `block_binding` inside `thinking`. The value `"drop_block"` drops the stale block, and `"error"` rejects the request. The 400 errors for a bad signature or a mismatched prefix surface as `anthropic.BadRequestError`.

```python
response = client.beta.messages.create(
    model="claude-sonnet-5-5",
    max_tokens=16000,
    betas=["thinking-binding-controls-2026-08-01"],
    thinking={
        "type": "adaptive",
        "display": "summarized",
        "block_binding": {"prefix_mismatch_behavior": "drop_block"},
    },
    tools=tools,
    messages=messages,
)
```